Over long weekends, a bakery chain's Claude agent reconciles flour orders with nobody at a screen. The developer has to decide what her script replies if the agent stops mid-job to ask whether it may go ahead with an action.

That stop comes from the permission policy in Claude Managed Agents (beta, `managed-agents-2026-04-01`). Her agent's `agent_toolset_20260401` entry contains:

```json
"default_config": { "permission_policy": { "type": "auto" } }
```

Under `{"type": "auto"}`, a tool call can pause and wait for the developer's approval; the name doesn't mean that every call proceeds by itself. When nobody is watching the run, the answer to a paused call is `deny`. Her weekend script should therefore reply `deny`. A handler that replies `allow` to every paused call should never be written, however much it would keep the job moving. On weekdays, when she is following the run, she can judge each paused call herself.